Side-by-side comparison of static HTML mockups is how the README of Anthropic's "How We Claude Code" workshop sample describes the output of its second phase. To get there, the AI is asked to explore 4 different designs for the app described in the phase 1 spec, a no-account, link-based bill-splitting app, and to build a set of HTML files covering each design's important screens. The request comes from the phase 2 planning prompt, `phase-2-planning/PROMPT.MD`, in the `how-we-claude-code` folder of the cwc-workshops repository.